**A credential that reaches only what it was scoped for**

An aquarium hires seasonal guides every summer, and its staff use claude.ai under Claude Enterprise. A developer is writing a program to handle the organization's administration during the hiring wave, and he needs to know what credential the program should present and how far it reaches.

The fit is an Enterprise Admin API key. It manages a Claude Enterprise organization through the APIs that the key's scopes cover, where scopes define which APIs the key can use. It is distinct from the Console Admin API key, which manages a Claude Console organization.

He lists the APIs that the program will call, such as the Admin API for managing members and groups, and makes sure the Enterprise Admin API key is created with scopes covering each one.